**Code review: a disconnect script for Claude Platform OAuth**

A pull request adds this shell command to end a customer's link. It targets the revocation endpoint of Claude Platform OAuth, a Beta Service.

```bash
curl https://auth.claude.com/v1/oauth/revoke \
  -H "Content-Type: application/x-www-form-urlencoded" \
  --data-urlencode "client_id=$CLIENT_ID" \
  --data-urlencode "client_assertion_type=urn:ietf:params:oauth:client-assertion-type:jwt-bearer" \
  --data-urlencode "client_assertion=$CLIENT_ASSERTION" \
  --data-urlencode "connection_id=$CONNECTION_ID" \
  --data-urlencode "user_profile_id=$USER_PROFILE_ID"
```

**Blocking: two targets in one request.** The endpoint implements token revocation (RFC 7009) and also accepts connection IDs and user profile IDs. It takes exactly one of `token`, `connection_id`, and `user_profile_id`, and it returns `invalid_request` for none or for more than one. Delete one of the last two lines.

**Which to keep.** The two IDs name different records. A user profile is a record in our own Claude organization (our organization account with Anthropic) standing for one of our customers. A connection records a link to our app, and its ID starts with `ocon_`. For a customer, the connection ties their Claude organization to one of our user profiles. For sign-in, it ties a person's Claude account to our app.

**If we send `token` instead.** A connection's OAuth tokens are the access token that `auth.claude.com` returns for it and, with `offline_access`, a refresh token. Note in the script's comments which kind of connection a token belongs to: a customer's access token bills that customer and no other, while the access token of a sign-in connection bills nobody.

**Missing: handling for `503`.** That status means the request didn't finish, and anything it ended stays ended. Retry with backoff, the same parameters, and a new client assertion. A `connection_id` retry works at any time, and a `user_profile_id` retry belongs within a day.